**Testing instead of guessing**

Every Monday, a logistics coordinator has Claude Cowork summarize carrier reports. He suspects Claude is doing more work than the job needs, but he has only a hunch to go on.

A simple comparison of effort levels can settle it. Effort is the setting in Claude Chat and Cowork that controls how thoroughly Claude works before returning an answer. To find the right level for a regular task:

1. Run the task at default effort.
2. Write down how long it took, how complete the answer was and how much revision it needed.
3. Run the same task again with effort one level lower.
4. Compare the results across three different task types.

He might use the carrier summary, a customer email and a spreadsheet cleanup as his three types, then see where the lower level holds up.